**`jwks_uri` in the `discovery` key lookup**

`jwks_uri` is the entry in an OIDC discovery document that Anthropic reads to find an issuer's public signing keys (its JWKS). It matters for Workload Identity Federation issuers on Claude Platform registered in `discovery` mode. Anthropic first fetches `<discovery_base or issuer_url>/.well-known/openid-configuration`, then downloads the JWKS from the `jwks_uri` found there. The first request goes to `issuer_url` unless you set the optional `discovery_base`, which exists for issuers whose discovery URL differs from `issuer_url`.